# Client-side tool search: how a conversation proceeds

Client-side tool search lets an application built on Claude Platform treat its tools as things that Claude discovers on demand. The Claude Cookbook recipe "Tool search with embeddings" (published November 24, 2025) builds the pattern in Python around one meta-tool, `tool_search`, whose job is to find other tools. The application runs the search itself by comparing an embedding of Claude's query with embeddings of the tools.

The intended flow has five steps:

1. Claude begins with `tool_search` as its only tool.
2. When Claude calls it, the application runs semantic search and returns the matching tools.
3. The discovered tools are available to Claude right away.
4. The application executes each discovered tool that Claude calls.
5. The cycle repeats until Claude has a final answer.

Steps 2 and 4 both end in a `tool_result` block, but the blocks carry different content, and the tool's name decides which kind is sent. A search is answered with a list of `tool_reference` content blocks, each of which names a tool:

```python
{"type": "tool_result", "tool_use_id": tool_use_id,
 "content": [{"type": "tool_reference", "tool_name": "get_stock_price"},
             {"type": "tool_reference", "tool_name": "get_market_news"}]}
```

Any other tool is run by the application, and its output goes back as a JSON string:

```python
{"type": "tool_result", "tool_use_id": tool_use_id, "content": mock_result}
```

In the recipe, step 4 is simulated by `mock_tool_execution(tool_name, tool_input)`, which exists for demonstration only. A real application would call actual APIs or services at that point. Among the finance tools, `get_stock_price`, `convert_currency` and `get_market_news` produce random or placeholder data, while `calculate_compound_interest` works out a real result from its inputs. A tool name that the function doesn't recognize receives a generic response with `"status": "executed"`.